**Controlling connections while keeping Anthropic supportability**

Some regulated environments must decide what users are able to connect Claude Desktop to, yet they do not want to give up supportability from Anthropic. For Claude Desktop on third-party (3P), an example set of configuration keys addresses that combination. It is the Restricted security profile. Like Standard and Locked down, it is a sample rather than a built-in preset, so the administrator tailors it and adds their cloud's inference-provider keys.